# Security review finding: API key present on the worker host

**Component.** A Python worker for a self-hosted Claude Managed Agents environment (beta), meaning an environment with `config.type: "self_hosted"` where the agent's bash, file and code tools execute in the team's own container.

**Observation.** The host exports `ANTHROPIC_API_KEY` so that a local script can halt individual work items.

**Risk.** That key is scoped to the entire organization. With it set on the worker host, the agent's tool calls are exposed to it.

**Why the key was added.** Halting a work item is a control-plane call. It authenticates with `x-api-key`, and the environment key that the worker polls with is not the credential for it. Over REST, the request is `POST /v1/environments/{id}/work/{work_id}/stop` with the `managed-agents-2026-04-01` beta header. The same header and authentication apply to `GET /v1/environments/{id}/work/stats`.

**Remediation.**

1. Unset `ANTHROPIC_API_KEY` on the worker host.
2. Move the script to a separate operations machine and keep the key there. The call needs two identifiers, the work ID and the environment ID, and returns `work.state`:

```python
import anthropic

client = anthropic.Anthropic()  # operations machine, never the worker host

def halt(work_id: str, environment_id: str) -> None:
    work = client.beta.environments.work.stop(work_id, environment_id=environment_id)
    print(work.state)
```

3. Leave the forwarding of `ANTHROPIC_WORK_SECRET` into sandboxes in place. It carries the per-session `secret` that memory stores require, and it is a different credential from the API key. Should it go missing, the worker logs `the work item carried no sessions token`. Restoring the forwarding is the fix; a single-process worker (poll and run together) that keeps logging the line is a case for support.